**How to reconnect to a Claude Managed Agents session in Go**

A Managed Agents session reports its activity as events, which the Go SDK exposes under `client.Beta.Sessions.Events`. A client that rejoins partway through needs both the past events and the live ones, without handling any event twice. The order of operations is fixed.

1. Open the event stream first, so that it starts buffering.
2. List the session's history and record every event ID.
3. Read the live stream and skip IDs that are already recorded.

```go
stream := client.Beta.Sessions.Events.StreamEvents(ctx, session.ID, anthropic.BetaSessionEventStreamParams{})
defer stream.Close()

seenEventIDs := map[string]struct{}{}
history := client.Beta.Sessions.Events.ListAutoPaging(ctx, session.ID, anthropic.BetaSessionEventListParams{})
for history.Next() {
    seenEventIDs[history.Current().ID] = struct{}{}
}
if err := history.Err(); err != nil {
    panic(err)
}

tail:
for stream.Next() {
    event := stream.Current()
    if _, seen := seenEventIDs[event.ID]; seen {
        continue
    }
    seenEventIDs[event.ID] = struct{}{}
    switch event := event.AsAny().(type) {
    case anthropic.BetaManagedAgentsAgentMessageEvent:
        for _, block := range event.Content {
            fmt.Print(block.Text)
        }
    case anthropic.BetaManagedAgentsSessionStatusIdleEvent:
        if event.StopReason.Type != "requires_action" {
            break tail
        }
    }
}
if err := stream.Err(); err != nil {
    panic(err)
}
```

Both iterators report failure after their loops end, through `history.Err()` and `stream.Err()`. Each new live ID joins the set before the type switch on `event.AsAny()` runs.

An idle event ends the tail only when its stop reason is something other than `requires_action`. That stop reason means the session is waiting on the client, so the loop continues and each paused call is answered at its own event. The code above omits that answering branch, and a working client has to add it.